# Building two helper functions for tool changes in Python

Offering and withdrawing tools in the Claude Messages API use differently shaped blocks, so small builders keep them apart. These helpers target the beta enabled by `inline-tools-2026-09-15`, using the Python SDK and `claude-opus-5-6`.

```python
def define_tool(definition):
    return {"role": "system", "content": [{
        "type": "tool_addition",
        "tool": {"type": "tool_definition", "definition": definition},
    }]}

def withdraw_tool(name):
    return {"role": "system", "content": [{
        "type": "tool_removal",
        "tool": {"type": "tool_reference", "name": name},
    }]}

def simple_tool(name, description, field):
    return {"name": name, "description": description,
            "input_schema": {"type": "object",
                             "properties": {field: {"type": "string"}},
                             "required": [field]}}

client = anthropic.Anthropic()
response = client.beta.messages.create(
    model="claude-opus-5-6",
    max_tokens=1024,
    betas=["inline-tools-2026-09-15"],
    tools=[simple_tool("get_weather", "Get the current weather for a location.", "location")],
    messages=[
        {"role": "user", "content": "Is flight LX 318 on time?"},
        define_tool(simple_tool("flight_status", "Look up a flight's status.", "flight")),
    ],
)
for block in response.content:
    if block.type == "tool_use":
        print(block.name, block.input)
```

`define_tool` passes a tool by value. It nests the complete tool under `definition`, inside a `tool` object of type `tool_definition`. In the call, `get_weather` stays in `tools` as the non-deferred tool, and a call to `flight_status` comes back as a normal `tool_use` block with a `name` and an `input`.

`withdraw_tool` accepts a name only, since `tool_removal` works by reference and `tool_addition` alone takes a definition. Removal isn't permanent: a withdrawn tool can be defined again or re-offered later in the conversation.

Extending `define_tool` to set a prompt cache breakpoint calls for two guards. `cache_control` may sit on the `tool_addition` block or inside the definition but not in both, so the helper shouldn't add it when the definition already has it. A definition with `defer_loading: true` can't carry it. Each breakpoint set this way counts toward the request's breakpoint limit.